**I'm taking inventory of the tools in the Dragonboat plugin for Claude and counted five with a get prefix. Did I get that right?**

Five is correct. The Dragonboat plugin's listing in the Claude marketplace shows these get tools:

```
get_custom_fields
get_org_integrations
get_portfolio_item_integrations
get_portfolio_item_pdlc_deliverables
get_system_field_names
```

Going by their names, two concern fields (`get_custom_fields` and `get_system_field_names`), and two concern integrations, one at the organization level (`get_org_integrations`) and one for a portfolio item (`get_portfolio_item_integrations`). The remaining tool, `get_portfolio_item_pdlc_deliverables`, is named for a portfolio item's PDLC deliverables. The get tools are a separate group from the plugin's tools whose names begin with `search_`.